In early June 2024, an engineer at a sports media company sketched an assistant that would fetch scores, weather, and ticket prices all at the same moment. Before building it, he checked whether the model could request the three lookups together. It could not at that time. When Anthropic made tool use generally available on May 30, 2024, it stated that the Claude 3 models were currently unable to support parallel tool calls. Tool use is the feature that lets Claude interact with external tools and APIs, and the limitation was stated for the Claude 3 models as a group. The release did include streaming, forced tool use, and image inputs, but his design could not rely on parallel calls from those models as of that date.